**Configuring Claude in Slack programmatically: who can do it**

A Claude Enterprise organization that wants to set Claude's instructions, model or reply mode for a Slack channel from code has a beta API for the job. Availability is limited to Claude Enterprise organizations. The feature is tied to this beta header value:

```
experimental-claude-tag-2026-10-21
```

That value identifies the beta of the Claude Tag API.